A medical writer knows a study only by its registry number and wonders how an assistant limited to web search would track down what is known about it.

The Clinical Trial Forecast skill, in Anthropic's anthropics/life-sciences repository, sets an order for this. It applies in a run that has no registry connector and no web fetch but may use web search, where a trial's record has to be built from search results. The skill tells Claude to search for the trial's NCT id, the identifier in the form NCT01234567 that names a registered trial. Once Claude knows the trial's acronym or title, it is told to search for those as well. The results of these searches supply the record's fields, and only values that a result states are filled in.